A hotel group runs a separate Claude organization for each brand, all linked under one parent. A developer is building a central scanner that collects the add-on files staff made for themselves, and he plans to ask every brand for its own credential.

One key can do it through the Plugins API, which serves Claude Enterprise organizations. A key with `read:org_audit` or `read:compliance_org_data` that is bound to the parent organization can download files of plugins in members' personal marketplaces (containers of plugins owned by a member) in any organization under that parent, provided the organization has access to the Plugins API. The second scope works while the Compliance API is on.

He names the brand's organization in the `organization_id` query parameter:

```
GET /v1/organizations/plugins/{plugin_id}/versions/{version}/content?organization_id={organization_id}
```

The Compliance API Activity Feed can record such downloads, though a record is not guaranteed.